An organization admin is the person who enables the Compliance API in a standalone Claude Console organization, provided that organization is eligible. A standalone Claude Console organization is one that has no parent organization above it. This differs from Claude Enterprise, where the primary owner, or a parent organization owner under Centralized Management, does the enabling.